A backend developer at a food delivery startup has been told to move the company's customer texts away from its current vendor. She also needs her own system to be notified about message events, and her manager keeps asking how many messages actually arrive.

All three jobs appear in the Claude marketplace listing for the Sent plugin, which sends and manages SMS, WhatsApp, and RCS messages with Sent. The listing says the plugin can be used to "build webhooks, analyze deliverability, and migrate from other messaging providers."

Migration from other messaging providers answers the move to Sent. Webhooks, which are calls that one system makes to another when something happens, answer the need for notifications. Deliverability analysis, the study of whether messages reach their recipients, answers her manager's question. These capabilities are the listing's own claims, and she can read them at claude.com/marketplace/plugins/sent.